**`allowedWorkspaceFolders` in WSL Code sessions**

`allowedWorkspaceFolders`, the Claude Desktop setting that produces the filesystem sandbox, restricts where a Code session in WSL can start. The session starts only in a folder that an entry names inside the distribution, or somewhere below that folder. An entry of this kind begins with `/` or `~`, where `~` stands for the distribution user's home. The distribution must also have the `bubblewrap` and `socat` packages.